**What breaks if we disable media URLs in the Claude Console?**

*Admin here. Before I turn off **Allow images and PDFs by URL**, what should our developers expect?*

Any Messages API request containing an image or PDF with a `url` source will fail with the error code `organization_media_urls_disabled`. Inside a message batch, each request of that kind comes back with an `errored` result.

The other two source types are unaffected: base64-encoded data and a `file_id` returned by the Files API. Developers can move to either one. This Python content block uses base64, with `image_data` holding the encoded string:

```python
{
    "type": "image",
    "source": {
        "type": "base64",
        "media_type": "image/png",
        "data": image_data,
    },
}
```